**Q: New to this. If I'd rather upload a prospect's documents than have Claude search my systems, what can I send, and can it get going while I track down the files? I'm in Claude for Financial Advisors.**

On the upload path of the prospect-intake skill, you can provide PDF, CSV or screenshot files, or you can paste text into the chat. Claude is not supposed to start early, though. The skill tells it to wait until the files actually arrive and not to proceed on a promise of files to come. It also forbids inventing holdings to fill a gap while waiting. The prospect's name is still required on this path, just as it is when Claude searches connected tools.